`Could not verify your worktree <path> this time` appears on an interactive Claude Code resume when the session's git worktree (its isolated checkout) couldn't be verified, usually for a transient reason. Claude Code keeps the worktree binding, which links the session to the worktree, and the session continues in the current directory without isolation. Resume again to retry. If the message keeps appearing, enter the worktree in a new session and read the refusal message shown there, which can name the main checkout's git metadata rather than the worktree's.